**`delivery.mode` on Claude Code's user prompt event**

`delivery.mode` is an attribute of the `claude_code.user_prompt` OpenTelemetry event, available in Claude Code v2.1.324 or later. It has the value `"mid_turn"` when Claude Code took the prompt from the queue while a turn was in progress. A message that a user queues while Claude is running tool calls is one example. When the prompt started a turn, Claude Code does not set the attribute at all.